**`$1`, `$2`, `$3`: positional arguments in Claude Code slash commands**

`$1`, `$2`, `$3` and onward are positional placeholders that capture individual arguments given to a Claude Code slash command. The command-development skill of Anthropic's plugin-dev plugin shows them in a pull request review prompt:

```markdown
Review pull request #$1 with priority level $2.
After review, assign to $3 for follow-up.
```

Running `/review-pr 123 high alice` fills `$1` with 123, `$2` with high and `$3` with alice. The expanded prompt is "Review pull request #123 with priority level high. After review, assign to alice for follow-up."